One workspace or the whole organization: attaching a customer-managed encryption key (CMEK) can start either scope of logging of Anthropic employee access. Check three cases in order and stop at the first that fits. An organization that carries its customers' traffic while offering them Enterprise Frontier Safeguards gets it workspace by workspace. Otherwise, on Claude Platform, Claude Platform on AWS, or Claude Models on Google Cloud (Anthropic managed), only the workspace holding the key gets it. Last, Claude Enterprise gets it organization-wide, excluding content in claude.ai. This logging feature is Access Transparency.